Sentry's plugin for Claude Code brings error monitoring and debugging directly into Claude Code. It connects to the user's Sentry environment, and from there the user can analyze production errors, investigate stack traces and identify patterns that run across issues. All three kinds of work are done through queries written in natural language.